**When I discard one of Claude's responses and a tool result arrives afterward, do I append another `user` message?**

Put it in the existing one. With async tools on the Messages API, you sometimes leave a response out of `messages`, for instance an empty response, or one that `max_tokens` cut off in the middle of a tool call. Once it's gone, the `user` message you sent last is still the end of `messages`, and the new `tool_result` belongs in that same message.

One limit shapes how you do it: a message can contain only one result for each call. If the message has nothing for that call, add the result. If it already holds a running result or a progress update for the call, you can't add a second block; you replace the block or leave it, depending on the case.